Filling in a vendor evaluation form, a procurement specialist reaches a line asking whether the AI model's processing can be kept inside the United States. He isn't sure which Claude plan lets him answer yes.

The feature he needs is US-only inference, which comes with the Claude Enterprise plan. Inference is the work a model does to process a request and produce its response, and US-only inference keeps the organization's inference within the United States. It is one of the security features that Enterprise offers in addition to everything in the Team plan, next to audit logs, SCIM, and customer-managed encryption keys.

He can name Enterprise on the form whichever way the company buys it, since self-serve and sales-assisted Enterprise plans have the same features.